Working on a grant-writing assistant, a developer copied a per-tool entry from the agent's built-in toolset and pasted it under an outside funding-database server. The copy still had its `type` field and the settings tuned for web lookups.

Those parts don't belong there. In Claude Managed Agents (beta, header `managed-agents-2026-04-01`), an `mcp_toolset` configures the tools of a Model Context Protocol (MCP) server, and each entry in its `configs` array accepts only `name`, `enabled` and `permission_policy`. Built-in agent toolset entries take a `type`, and MCP tool entries do not. The web settings available on `web_search` and `web_fetch` do not apply to MCP tools either. A trimmed version, where `type` appears only on the toolset itself:

```json
{
  "type": "mcp_toolset",
  "mcp_server_name": "funding-db",
  "configs": [{ "name": "search_grants", "enabled": true }]
}
```